**11 integrations and 5 skills in one package**

Eleven MCP server integrations, which supply data sources and tools, and five analysis skills are bundled together for life science researchers in one Anthropic package. The skills are named Single-Cell RNA QC, scvi-tools, Nextflow Pipelines, Instrument Data to Allotrope and Scientific Problem Selection. That package is the Bio-Research plugin, found in the anthropics/knowledge-work-plugins repository on GitHub.